**Q: Did Datadog design Temper in one go, or did it come out of earlier work?**

Temper, Datadog's kernel that verifies and deploys agent-written specifications, came out of earlier work. The July 2026 claude.com article on Temper traces a path through three projects: Courier, BitsEvolve and Helix. Each one exposed the bottleneck for the next and let Datadog grow its ambition.

The article frames that path with two terms. Mechanization means agents are doing more of the work. Industrialization means the work becomes repeatable, verifiable, controllable and scalable. At Datadog, the article says, this didn't happen all at once.